**Withholding persists after new instructions are saved**

Withholding, on the Claude Compliance API's user preferences endpoint (beta, Claude Enterprise only), makes the endpoint treat a member as having no instructions. It follows certain domain-claim outcomes or a personal-data move started before September 1, 2026 (UTC), and text the member saves later does not lift it. The default response omits the member. Under `include_unset=true` the member is listed with both values empty:

```json
{
  "user": {
    "id": "user_01WxYzAbCdEfGhJkMnPqRsTu",
    "email_address": "priya@example.com"
  },
  "conversation_preferences": null,
  "cowork_global_instructions": null
}
```